Booking rooms for a cousin's wedding, Priya has three groups to house: college friends on tight budgets, aunts who want something comfortable but moderate, and the couple's parents, who are willing to pay more. She recognizes several hotel names but cannot tell which ones are the cheaper options.

The Wyndham Hotels and Resorts listing in the Claude marketplace sorts Wyndham's brands into three tiers. Economy brands include Super 8, Days Inn, Microtel and Travelodge. Midscale brands include La Quinta, Baymont, Ramada and Wingate. Upscale brands include Wyndham, Wyndham Grand, Dolce and Registry Collection Hotels. The listing gives these as examples of each tier. Using the plugin in Claude, Priya could look at economy brands for the friends, midscale brands for the aunts and upscale brands for the parents.